A developer plans to cut Claude API spend by dropping unused `tools`, shortening `system` and moving the workload to another model. Each of those changes, like any edit to conversation history, needs a lookup first. Whether a model runs the preserved thinking check, and what follows if the check fails, depends on the model, so assumptions carried over from one model may not hold for the next. Anthropic states both points on its Preserved thinking page.